`settings = {}` is how you empty a Slack workspace's Claude Tag settings in Terraform, and it has to be applied before the workspace resource is destroyed.

```hcl
settings = {}
```

It clears `enabled`, `instructions`, `model`, `environment_id`, and `guest_policy`. Two warnings come with it. Clearing `enabled` can switch Claude on or off across the workspace, and the apply fails if the workspace stores a restricted runner pool. The Claude Tag API is in beta, and only Claude Enterprise organizations have access.